**Worked example: tracing four Claude models across the AWS platforms**

An engineer has shortlisted four models for a tutoring app that will run on AWS. The app needs per-message effort, the Messages API beta in which a `system` message sets a new effort level for later turns. She writes down the three supported lists first.

- Amazon Bedrock: Claude Fable 5.1, Claude Mythos 5.1, Claude Opus 5.5.
- Amazon Bedrock (`bedrock-runtime`), which is listed separately: Claude Fable 5.2, Claude Mythos 5.2, Claude Fable 5.1, Claude Opus 5.6, Claude Opus 5.5, Claude Sonnet 5.6. Here the beta value travels in the request body's `anthropic_beta` array.
- Claude Platform on AWS: Claude Fable 5.2, Claude Fable 5.1, Claude Opus 5.6, Claude Opus 5.5, Claude Opus 5, Claude Sonnet 5.6, Claude Sonnet 5.5, Claude Haiku 5.5.

Next she checks each candidate.

1. **Claude Mythos 5.1** appears only under Amazon Bedrock. Claude Platform on AWS lists no Mythos model, and the Mythos version under `bedrock-runtime` is 5.2.
2. **Claude Haiku 5.5** appears only under Claude Platform on AWS. Neither Bedrock list includes it.
3. **Claude Fable 5.1** is on all three lists.
4. **Claude Opus 5.5** is on all three lists too.

Both Claude Fable 5.1 and Claude Opus 5.5 cover AWS fully. They differ outside it: Claude Fable 5.1 is missing from the list for Microsoft Foundry (hosted on Azure). Claude Opus 5.5 is the one model with per-message effort on every listed platform, namely the three AWS ones, the Claude API, Google Cloud (Anthropic managed and Google managed) and both Microsoft Foundry hostings.